To get the latest copy of a live football score page, Tomás has been appending a random number to each URL before Claude reads it. He would like a supported setting instead of this trick.

The beta Messages API has one in `web_fetch_20260309`, the web fetch tool version with a `use_cache` parameter for bypassing cached content. The `web_fetch_20260318` version accepts `use_cache` too. The versions `web_fetch_20250910` and `web_fetch_20260209` lack it, so Tomás first checks the `type` in his tool definition. The `name` remains `web_fetch` in every version.

```json
{"type": "web_fetch_20260309", "name": "web_fetch", "use_cache": false}
```

With `use_cache` set to `false`, the tool skips the cache and fetches fresh content. That value is meant only for rapidly-changing sources, such as live scores, or for cases where the user explicitly asks for fresh content.